An image saved at the common 100 dpi default looks blurry in Slack, which is the reason for a minimum of 200 dpi on oncall charts. Resolution is not the only check: clipped elements, overlapping labels and a takeaway that cannot be seen at Slack preview size are caught by having Claude open and inspect the saved PNG before it posts. Both requirements are among the rules for every chart in `references/charts.md` of the claude-tag-oncall plugin.